To let Claude query an inventory server, a developer at a garden-supply wholesaler adds `mcp_servers` to her `/v1/messages` requests. The calls succeed, and she takes that as a sign that her organization's no-retention arrangement covers them.

The MCP connector is marked "No" for zero data retention (ZDR) in Anthropic's feature eligibility tables, and its data is retained according to standard policy. Under both Legacy ZDR and Enterprise Frontier Safeguards ZDR (EFS ZDR, in beta), the Claude API can't be relied on to block a feature marked "No", unless the feature's Details entry says otherwise. Any data that such a feature handles falls outside the ZDR arrangement and follows the feature's own documented retention policy. The dependable check happens before shipping: she looks up each feature's ZDR value and Details entry, then reads the retention policy of anything marked "No".